`./start.sh` starts the sandbox side of the NVIDIA OpenShell quickstart for Claude Managed Agents in anthropics/claude-quickstarts. It does three things: it checks the OpenShell gateway (the local service that creates sandboxes), builds the `shs-openshell` image, and starts the poller that claims sessions from the self-hosted environment. The script is meant to be left running.

```sh
./start.sh
```

On a healthy start, the last line of its output is `polling env=env_...`.